Whether an RBAC (role-based access control) Group is getting Claude Code managed settings created or having them replaced, the beta Claude API handles it with the same call: a POST to `/v1/organizations/claude_code/managed_settings/rbac_groups/{rbac_group_id}`, with the group's ID filled in. That create-or-replace operation is called Set RBAC Group Claude Code Managed Settings.